tl;dv's sales playbook monitoring system, which is powered by Claude and analyzes sales calls against sales methodologies, lets sales managers track team performance across up to 30 meetings at once. Through a dashboard, managers can also identify areas for improvement and provide data-driven coaching. Raphael Allstadt, tl;dv's co-founder and CEO, said sales teams had shown significant interest because the feature scales coaching that would previously have taken hours of manual effort.